**Who does what when setting up a Compliance API sandbox for every endpoint? I need to assign the tasks.**

The work has three steps:

1. **Anthropic representative:** sets up the Claude Enterprise sandbox organization once you contact them. With an existing Claude Enterprise organization, the primary owner can enable the Compliance API directly in claude.ai.
2. **You:** create a Claude Console organization at `platform.claude.com`, using the same email address.
3. **Claude Enterprise primary owner:** opens the Organization and access page under **Organization settings** in claude.ai and links the two under a shared parent with **Merge organizations**.

That section appears only with a parent organization and a verified domain, and hybrid deployments or Centralized Management enrollment hide it. After linking, create keys and start querying.